**Letting Claude see your calendar information**

Someone who has linked Gmail to Claude may next want help that depends on what is in their calendar. Email and calendar are handled by two different connectors, the integrations through which the Claude apps reach other services. Searching messages and writing replies is the work of the Gmail connector. For access to calendar information, the one to use is the Google Calendar connector, which is documented separately from Gmail.